Code sent to run inside a web page through the Claude Messages API browser toolset must leave out `return`. The result is taken from the value of the last expression, so the right form is the expression itself. While it runs in the page context, the JavaScript can reach the DOM, `window` and the page's variables. These rules belong to the `javascript_exec` action, whose input is typed `BrowserJavaScriptExecInput`. Here the expression `1 + 1` is written directly, with no `return` in front of it:

```json
{
  "text": "1 + 1"
}
```